**Comparison: local runs and AgentCore runs of the Long-Horizon Coding Agent Demo**

The archived Long-Horizon Coding Agent Demo (`anthropics/riv2025-long-horizon-coding-agent-demo`, AWS re:Invent 2025) can run locally or in a container on AWS Bedrock AgentCore. Its ONBOARDING.md guide notes differences in credentials and in logging.

**Starting point.** A local run has no GitHub integration or AgentCore and runs the Claude SDK directly:

```bash
python claude_code.py --project canopy
```

**Secrets.** `ANTHROPIC_API_KEY` is needed only for local runs and not on Bedrock. The other secret, `GITHUB_TOKEN`, is marked required and is fetched from AWS Secrets Manager at runtime.

**Non-secret configuration.** The guide marks six such variables as required. Setting `CLAUDE_CODE_USE_BEDROCK` to `1` selects the Bedrock endpoint, and `AWS_REGION` is `us-east-1`. `AGENT_RUNTIME_ID` holds the AgentCore runtime ID, and `EXECUTION_ROLE_ARN` holds the container's IAM role. `PROJECT_NAME` (`canopy`) says what to build, and `BASE_BRANCH` (`main`) names the branch of the harness, the code that runs the agent.

**Logging.** Under AgentCore, `print()` output never reaches CloudWatch. Only Python `logging` output does, via OTEL (OpenTelemetry) auto-instrumentation. For that reason `bedrock_entrypoint.py` configures logging at the `logging.INFO` level, creates its logger with `logging.getLogger("agent.entrypoint")` and calls `logger.info(...)`. The name `agent.entrypoint` then serves as the filter for CloudWatch entries.

`claude_code.py` handles output differently. There, `LoggingManager` from `src/logging_utils.py` wraps `print()` to add timestamps and write to a log file. The wrapper applies only within the agent session loop and has no effect in `bedrock_entrypoint.py`.